Domain lists for web tools on self-hosted Claude Managed Agents, such as `web_tools.allowed_domains` and `web_tools.blocked_domains`, have no limiting effect on search queries. They govern which domains agents can read. Every query that an agent makes with `web_search` is still sent to the search service used by the inference provider, whatever domains the lists contain.